**Repeating a refused call in Claude Code**

A call that was refused should be attempted again only when the user asked for that specific call. Since Claude Code 2.1.331, that is what Claude is told when a hook signals a retry after a denial. The hook concerned is `PermissionDenied`, and the signal whose meaning the release changed is its `retry: true` value.